**When the need is a Zoom recording itself**

Requests for something to play back, for a resource that can provide a transcript, or for the recordings belonging to a given user or date range all point the same way in the Zoom plugin's zoom-mcp skill. They go to the recording-oriented retrieval path on the Zoom MCP server. Before it can be used, both `cloud_recording:read:list_user_recordings` and `cloud_recording:read:content` must be in place as scopes. The plugin is partner-built and sits in Anthropic's knowledge-work-plugins GitHub repository.